**Q: Our organization is on zero data retention. How do the `safeguards_storage` values behave for us in Update Workspace?**

For zero data retention organizations, `inference_data_privacy.safeguards_storage` also controls retention of the data that Anthropic's safeguards systems keep for the Workspace:

- `none` turns retention off and detaches this field's External Storage.
- Changing to `external` turns retention on, with data going to the External Storage that `external_storage_id` names.
- Changing to `internal` has to be done in the Console.

The Claude API call is `POST /v1/organizations/workspaces/{workspace_id}` (beta organization API) with the `anthropic-beta` value `efs-2026-10-01`. Use an OAuth token or an API key that belongs to a user or service account. An Admin API key can set only `none`, and only when the change doesn't detach storage.